**Decision guide: choosing an AWS offering when you want OpenTelemetry traces of Claude**

A team that runs Claude through AWS has three offerings to compare: Claude Platform on AWS, Amazon Bedrock and Amazon Bedrock (bedrock-runtime). Their support for OpenTelemetry, the vendor-neutral tracing standard that records each request as a trace made of spans, is not identical. The deciding question is which API the team wants to observe.

**If you only trace Messages API requests,** any of the three will do. Claude Platform on AWS, Amazon Bedrock and Amazon Bedrock (bedrock-runtime) each have OpenTelemetry tracing available for the Messages API, on all models. Tracing gives you no reason to prefer one, so decide on other grounds.

**If you want traces of Managed Agents sessions,** choose Claude Platform on AWS. It is the one AWS offering where OpenTelemetry covers Managed Agents as well as the Messages API, again on all models. Neither Bedrock variant lists Managed Agents for tracing, and moving from Amazon Bedrock to Amazon Bedrock (bedrock-runtime), or the reverse, does not add it.

**If you use the Messages API today and may adopt Managed Agents later,** weigh the same difference now. Claude Platform on AWS lists both APIs, while the two Bedrock offerings list the Messages API alone.

**If you are still choosing a model,** treat that as a separate decision. Every Claude model has OpenTelemetry available, so the model you settle on will not change which of these branches applies to you.